**Q: I run a small gardening blog and noticed visits from something called "Claude-User." Is that Anthropic scraping me for training? What happens if I turn it off?**

Anthropic's robot for collecting potential training content is a different one, ClaudeBot. Claude-User supports people who are using Claude: when an individual asks Claude a question, Claude may visit websites through the Claude-User agent.

Having a separate agent lets you decide whether your site can be reached through these user-initiated requests. If you disable Claude-User, Anthropic's system is prevented from retrieving your content in response to a user's query. The trade-off is that your blog may become less visible in user-directed web search, so consider whether you want that before blocking it.